A heating-repair dispatcher has pinned specific Opus and Sonnet versions in its configuration file. Its developer is moving the dispatch logic to an agent session and wants to know whether those pins can stay or must change.

Check them against the models that Claude Managed Agents supports. The feature is in beta on the Claude API and Claude Platform on AWS. Seven Opus models are supported: `claude-opus-5-6`, `claude-opus-5-5`, `claude-opus-5`, `claude-opus-4-8`, `claude-opus-4-7`, `claude-opus-4-6`, and `claude-opus-4-5-20251101`. Four Sonnet models are supported: `claude-sonnet-5-6`, `claude-sonnet-5-5`, `claude-sonnet-5`, and `claude-sonnet-4-6`.

A pin on `claude-opus-4-7` or `claude-sonnet-4-6` can stay as it is. Copy identifiers exactly: among these eleven, only `claude-opus-4-5-20251101` carries a date suffix. If the file names an Opus or Sonnet version that is missing from these lists, replace it with a listed one.